Just Listed is a plugin in the Claude marketplace for making real estate listing videos. It works directly in Claude and takes a user's own photos and clips as its material. The finished video has smooth camera moves, music, a title and the user's agent card, along with a voiceover that comes from either the user's own recording or a script. Each video the plugin produces carries a small tag that reads "Made with Just Listed".